**Q: I've run platform teams for years, and I suspect the way we use Claude Code on Google Cloud will keep shifting. Am I right, and does that make a measurement framework pointless?**

You're right about the shift. The claude.com article on managing costs and demonstrating ROI for Claude Code on Google Cloud (October 27, 2026) expects two things to evolve: how organizations use Claude Code on Google Cloud, and the value that they derive from it. The reason it gives is that the amount and type of work delegated to Claude keep getting deeper and more diverse. A framework still has a use, though. The article presents control → track → prove (set guardrails, monitor spend, show value) as "a stable starting point for measuring every aspect and outcome of your Claude Code deployment."